**From a question about engineers' pay to a SELECT statement**

"What are the names and salaries of employees in the Engineering department?" is the sample question in the Claude Cookbook's Python text-to-SQL walkthrough. Sent to `claude-opus-5-5` along with the schema of an employees table holding an ID, name, department and salary per person, it came back as SQL. Running that SQL on the SQLite test data returned `('Jane Smith', 75000)` and `('Emily Brown', 80000)`. The statement Claude generated was:

```sql
SELECT name, salary
FROM EMPLOYEES
WHERE department = 'Engineering';
```